**Decision guide: which EFS role touches this prefix, and what must its write carry?**

Suppose a customer points at a prefix in its Amazon S3 bucket for Enterprise Frontier Safeguards (EFS) on Claude Platform and asks what Anthropic can do there. The CloudFormation template answers by prefix. Two terms recur: SSE-KMS is server-side encryption requested as `aws:kms`, and `If-None-Match` makes S3 refuse a write onto a name that is already taken.

**If the prefix is `transcripts/`,** look at `anthropic-efs-${RoleDigest}-transcripts`. Through it Anthropic writes transcripts, lists them and permanently deletes them, but it cannot read one. A write is `s3:PutObject` under source identity (the session's job label) `anthropic-efs-transcripts`. It has to ask for SSE-KMS, give the full ARN of the stack's key, and send `If-None-Match`. Every transcript is therefore encrypted under that key. The review role cannot read transcripts either.

**If the prefix is `review-cases/`,** the role is `anthropic-efs-${RoleDigest}-review`, which writes, reads and lists cases. The write needs SSE-KMS and the key's ARN. This is the exception among these prefixes: the policy puts no `If-None-Match` condition on case writes.

**If the prefix is `review-summaries/` or `review-notices/`,** the review role writes there, and both rules apply: SSE-KMS naming the stack's key, plus `If-None-Match`.

**If the prefix is `review-responses/`,** the objects are the customer's responses. The review role reads and lists them. It has no way to write, change or delete them.

| Prefix | SSE-KMS with key ARN | `If-None-Match` |
|---|---|---|
| `transcripts/*` | Required | Required |
| `review-cases/*` | Required | Not required |
| `review-summaries/*`, `review-notices/*` | Required | Required |